**When a session stops because of the account**

Two situations bring work to a halt rather than letting it carry on under other credentials. An expired Team or Enterprise login usually ends the run, with no fallback to a saved Console sign-in. A computer signing in to a different account stops Remote Control. In the desktop app, Remote Control also leaves out earlier messages owned by another account when it starts. These behaviors arrived in Claude Code 2.1.340.